Plugin themes in the Code part of Claude Desktop gained two additions in v6.28899.6, released on 2026-11-20: message styles and sound. The sound came with a condition. It plays only after the user presses the speaker in the session's title bar, so a plugin theme that includes sound stays silent in a Code session until that speaker has been pressed.